**Making a local MCP server available to Claude Code**

Once an MCP server (a program that gives Claude callable tools) is answering Streamable HTTP requests on your machine, Claude Code has to be told about it before Claude can use its tools. Registration takes a name for the server, the HTTP transport, and the local URL. A successful attempt prints a line like `Added HTTP MCP server quickstart with URL: http://localhost:3000/mcp to local config`. The subcommand that does this is `claude mcp add` with `--transport http`:

```bash
claude mcp add --transport http quickstart http://localhost:3000/mcp
```